The Claude enterprise search project is starred in each user's sidebar by default when the feature is enabled for a Team or Enterprise organization. It appears there as "Ask {org name}". A user who prefers to unstar or hide it can do so in two clicks: select the "..." next to the project in the sidebar, then choose "Unstar".